When Word rejects a suggestion from Claude, or an edit made with Claude's text or list editing tools, the Claude for M365 add-in compares the error message with a fixed list of sentences and error codes. Anthropic learns which entry matched, or just that the message or code is unlisted, but the metric omits the wording. A sentence match implies English messages, since Word translates them. Edits that Claude makes by running a script fall outside this count. The result travels only on the metric that counts the refusal; other metrics, usage events, and the traces and logs sent to Anthropic lack it.